**What can go in `Source`?**

*I'm staring at `new DocumentBlockParam { Source = ??? }` in the Claude C# SDK. I tried handing it a file path string. What does it actually want?*

It wants a source object. `DocumentBlockParam` is the content block for document input, and its `Source` is the union `DocumentBlockParamSource`, which holds exactly one of five types:

1. `Base64PdfSource`
2. `UrlPdfSource`
3. `PlainTextSource`
4. `ContentBlockSource`
5. `FileDocumentSource`

If your path points to a local PDF, one route is to base64-encode the file's contents and use the first type:

```csharp
new DocumentBlockParam { Source = new Base64PdfSource { Data = base64String } }
```

`base64String` holds the encoded PDF. `Base64PdfSource` sets its own `MediaType` and `Type`.